**What would a "90% MCP Compliant" badge on an SDK tell me?**

It shows the SDK's compliance score. Under SEP-1730, the Model Context Protocol (MCP) proposal created on 2025-10-29, each SDK gets a percentage score based on its conformance test results, and that score can be displayed as a badge like the one you quoted.

The score maps to tier thresholds. Tier 1 ("fully supported") requires 100% compliance, Tier 2 ("commitment to be fully supported") requires 80%, and Tier 3 ("Experimental") sets no minimum. An SDK at 90% clears the Tier 2 threshold and falls short of Tier 1. The score is only one criterion, because Tiers 1 and 2 also have maintenance and documentation requirements.